**Four security goals served by one Claude feature**

Blocking personal accounts on the corporate network supports data loss prevention, and stopping unauthorized Claude usage keeps shadow IT under control. Enforcing data residency and access policies addresses compliance, while complete visibility into access attempts forms an audit trail. Members of Enterprise plans and Console organizations get these four benefits from Tenant Restrictions, which allow only approved organizational accounts on a network.